**Who can change whether Claude Tag replies untagged**

Out of the box, a person who is in the channel and also belongs to the Claude organization can decide whether Claude Tag answers without being tagged, and can rewrite the channel's standing rules. If such a member finds they cannot edit either one, an admin may have set the channel's settings page to read-only for members, which admins are able to do. On that page the standing rules are the channel instructions, and the control for untagged replies is named Respond automatically.